Is an entry that pairs an executor model with an advisor model limited to its six dedicated parameters? No. On the Claude Messages API, the beta advisor tool also takes the settings shared by every tool definition. There are four: `strict` (associated with structured outputs), `defer_loading`, `allowed_callers` and `cache_control`. The last is a separate property from the advisor-specific `caching` parameter, which switches on prompt caching for the advisor's own transcript.